**Team briefing: early June 2026 Claude Platform changes, by owner**

**For the Apple app developers.** A Swift package, released in beta, makes Claude available inside Apple's Foundation Models framework. Claude appears as a `LanguageModel` that runs server-side, and Swift code reaches it through the `LanguageModelSession` API already used for Apple's on-device model. It targets iOS 27, macOS 27, visionOS 27 and watchOS 27 (beta).

**For the AWS administrators.** Two more endpoints now work on Claude Platform on AWS, each with an IAM action that authorizes it. To list pending work for a self-hosted sandbox with `GET /v1/environments/{id}/work`, a caller needs `GetEnvironment`. To read the Compliance API Activity Feed with `GET /v1/compliance/activities`, a caller needs `ListComplianceActivities`.

**For the agent engineers.** Vaults in Claude Managed Agents gained environment variable credentials on June 9, 2026. When a CLI, an SDK or another service in the agent's sandbox authenticates by reading an environment variable, this credential type injects the secret securely. List the tools that your agents run and note which ones log in this way.

**For the backend team.** Search configuration for the model ID `claude-opus-4-1-20250805`. That is Claude Opus 4.1, whose deprecation was announced on June 5, 2026. Its retirement on the Claude API was set for August 5, 2026, two months after the announcement, and Anthropic recommends Claude Opus 4.8 as the model to move to.